The effort sweep, a comparison in which only `output_config.effort` changes across otherwise identical Claude API requests, settles whether more effort still buys accuracy on a workload. Task difficulty is no substitute for it. On one deep-research benchmark, published scores stayed nearly level across `low`, `medium` and `high` even as cost per task climbed. Effort scales thinking and tool-call depth and is available only on models that expose the parameter.